**Working out whom a sign-in setup acts as**

Omar maintains an inventory that maps each outside system to the Anthropic identity it signs in as. His report reads a single ID field, and some rows come out empty.

His input is the `platform_federation_rule_created` activity from the Claude API's compliance activities feed (`GET /v1/compliance/activities`), logged when an OIDC federation rule is created to let an external identity provider's tokens authenticate. The report should branch on `target_type`, which says what the rule authenticates as:

- `target_id` is the tagged ID of the service account, such as "svac_...". It is absent when `target_type` is "user" or "oauth_app".
- For "user", the target is identified by token-claim lookup rather than a fixed ID. `target_lookup_attr`, present only for "user", names the rule attribute whose value resolves the target user.
- For "oauth_app", `oauth_app_id` names the targeted app, such as "clid_...". It is present only for that type.